A security analyst at an insurance company is reviewing a draft macOS sandbox profile that blocks nearly all file reads, and she needs to know what has to stay readable. The profile is part of the corporate launcher that starts Claude Code for Code sessions in Claude Desktop on 3P.

Beyond Apple's `bsd.sb` profile and `process-fork`, the launcher's sandbox must let Claude Code read at least:

- the certificate files that the launcher passes
- `/etc/hosts`
- `/Library/Application Support/ClaudeCode/`
- `~/Library/Application Support/Claude-3p/local-agent-mode-sessions/`
- `com.anthropic.claudecode.plist` under `/Library/Managed Preferences/`
- `~/Library/Caches/claude-hostloop-plugins/`

Four folders need a narrower kind of access: their owner and permissions must be readable. Those are `/`, `/Library`, `/Library/Application Support`, and `/Library/Managed Preferences`. She notes in her review that a `sandbox-exec` profile gives the commands Claude runs the same access as Claude Code, certificate files included.